**Per-user cap versus company cap on Claude Enterprise: which wins?**

*I've run a Claude Enterprise org for a while and I'm finally tightening budgets. If I give one developer a generous personal cap, can they go past the company-wide cap?*

No. Claude Enterprise offers spend limits at two levels. The organization-level limit is the maximum spend for all usage across the organization, and the individual-level limit is the maximum spend for one specific user. The two work hierarchically: a user cannot exceed their individual limit or the organization limit, whichever is lower.

A generous personal limit therefore doesn't override the organization's ceiling, and leftover room in the organization limit doesn't let someone pass their own individual limit. Both levels are set in Organization settings > Usage.